This command makes `~/.claude` and Claude Code's runtime-file directory (`CLAUDE_CODE_TMPDIR`, or `/tmp/claude` when that is unset), then writes an empty `{}` to `~/.claude.json` if the file is missing:

```bash
mkdir -p ~/.claude "${CLAUDE_CODE_TMPDIR:-/tmp/claude}" && { [ -f ~/.claude.json ] || echo '{}' > ~/.claude.json; }
```

Run it on Linux and WSL2 ahead of the first Claude Code launch and following each restart, since `/tmp` may be cleared by one. It is needed because, on those platforms, write grants take effect only for existing paths in the sandbox runtime, the beta research preview `@anthropic-ai/sandbox-runtime`.